Thousands of survey comments from a city's transit riders need sorting by theme, and a PHP worker sends them to Claude one after another. It paces itself with a fixed pause chosen by guesswork. The developer would rather see how much room is left before the rate limit.

The response headers report that, and the Claude API PHP SDK exposes them through `->raw`, which returns the HTTP response:

```php
$response = $client->messages->raw->create([
    'model' => 'claude-opus-5-6',
    'maxTokens' => 1024,
    'messages' => [['role' => 'user', 'content' => 'Hello']],
]);

echo $response->getHeaderLine('anthropic-ratelimit-requests-remaining'), "\n";
echo $response->getHeaderLine('anthropic-ratelimit-tokens-reset'), "\n";
$message = $response->parse();
```

`getHeaderLine()` reads a header by name, so the worker can base its pacing on those values. Calling `parse()` afterward gives the normal message result from the same response. Note that `->raw` methods take one array of camelCase keys in place of named arguments.